An art student is working out a generative piece for her thesis and wants to make it with her own hands. She would like an assistant that thinks through ideas with her, and a way to get back to that arrangement if it starts constructing things itself.

The TouchDesigner plugin for Claude includes td-colab, a skill that sets a collaborative mode. Its description addresses Claude directly: "you're a thinking partner in TouchDesigner, not a builder."

Two conditions call for loading it. One is when Claude is sliding into auto-building. The other is when the collaborative frame needs to be reset. For the student, td-colab is the skill intended for the moment when the session drifts from shared thinking toward automatic construction. It differs from skills such as td-chop-family, whose stated job is to build CHOP chains.